Where do a tool's arguments, its output and the reasoning that led to the call belong in an eval transcript for the claude-api skill's report? Each call gets a turn of its own in `traces/<id>_rep<k>.json`. The arguments are pretty-printed into the `content` string, the tool is identified by `name`, and any preceding extended thinking from Claude is placed in the optional `thinking` field. That turn has `"role": "tool_call"`:

```json
{"role": "tool_call", "name": "get_quote", "content": "{\n  \"symbol\": \"AAPL\"\n}", "thinking": "Need the current price."}
```

The output follows separately, with `"role": "tool_result"`:

```json
{"role": "tool_result", "content": "{\"price\": 187.42}"}
```